Overnight, a catering company's assistant sits idle on one conversation because a vendor's pricing job never reported back. Claude had ended its turn after starting the job, and the code waited forever.

With async tools on the Claude Messages API, where a slow call is answered with `status: "running"` and completed later, the API measures no timeout. After `end_turn`, the application sets its own limit, longer than its slowest tool takes. When the limit passes, it ends the running calls with a `failed` result that starts with the job ID, adds any unsent output, and closes with a fixed sentence:

```json
{
  "type": "tool_result",
  "tool_use_id": "toolu_01",
  "content": "Job 8. This tool call was stopped before it finished. Its outcome is unknown.",
  "status": "failed"
}
```

That result only tells Claude that the call has ended. Stopping the job itself is up to the application's code.